**Fetching the next page of tunnels**

When one response from the Claude API's List Tunnels endpoint doesn't contain every tunnel, its `next_page` field holds an opaque cursor string. Sending that string back in the `page` query parameter retrieves the following page; a `next_page` of null means there are no more results. Below, `$NEXT_PAGE` holds the cursor. As part of the research-preview Tunnels API, this can change with no deprecation period, and the beta header is required.

```bash
curl "https://api.anthropic.com/v1/tunnels?page=$NEXT_PAGE" \
    -H 'anthropic-version: 2026-10-21' \
    -H 'anthropic-beta: mcp-tunnels-2026-06-22' \
    -H "Authorization: Bearer $ANTHROPIC_API_KEY"
```